Wholesale orders reach a flower farm as loose paragraphs: "Could we get forty stems of ranunculus for the shop on Friday?" The developer of the farm's ordering tool wants each message to become a row with a flower name, a quantity and a delivery day, so that the harvest list builds itself.

This job is data extraction, and on the Claude API the feature for it is structured outputs. They turn unstructured text, whether an invoice or an order message, into fields that application code can read. It works because the request carries a JSON schema, a description of the wanted fields and their types, and Claude's response follows it.

With the Anthropic Python SDK, the developer defines the three fields in a Pydantic class, passes that class as `output_format` to `client.messages.parse()` with a supported model such as `claude-opus-5-6`, and reads `response.parsed_output`. The feature is stable.